Dreams, which Claude Platform offered as a research preview at the time, extended its list of supported models on July 10, 2026. The two models added that day were Claude Sonnet 5 and Claude Fable 5. Support for Claude Opus 5 followed on August 1, 2026, with Dreams still labeled a research preview.